# Decision guide: should an MCP implementation use Roots?

Roots is the Model Context Protocol (MCP) feature through which a client exposes filesystem "roots" to a server, meaning the directories and files that the client considers relevant. A server can request the list from a supporting client and focus its operations there. SEP-2577 deprecated the feature as of protocol version `2026-07-28`, and that status decides most cases.

**You are building a new client or server.** Leave Roots out, because new implementations SHOULD NOT adopt it. Pass directories or files in one of three ways:

- tool parameters
- resource URIs
- server configuration

**You maintain an implementation that already uses Roots.** Plan a move to one of those three mechanisms, since existing implementations SHOULD migrate.

**You need to know how long the feature stays.** Under the feature lifecycle policy, Roots remains in the specification for a minimum of twelve months after the release of the `2026-07-28` revision. After that period it is eligible for removal. The twelve months are a floor and do not fix a removal date.

**You want to confine a server to one folder.** Roots is the wrong tool regardless of the deprecation. A root tells the server where the relevant files are, but MCP does not enforce the boundary. Servers SHOULD respect it, yet the roots themselves are informational guidance and provide no access control.